Imagine a Claude API turn in which `claude-fable-5-2` runs and declines, and `claude-opus-4-8` takes over through the beta `fallbacks` parameter. The response content records that handoff, with the declining model under `from.model` and the continuing model under `to.model`. The record is a content block whose type is `"fallback"`, and every model that ran and declined during the turn produces one. Sticky turns are the exception, since a fallback model serves them with no such block. TypeScript narrows by type first:

```typescript
for (const block of response.content) {
  if (block.type === "fallback") console.log(block.from.model, block.to.model);
}
```